A university library routes its research-assistant agents through a campus service that accepts model requests but refuses any that ask for the reply in pieces. It sends back whole answers or an error. The library's developer is about to move self-hosted Claude Managed Agents off release 0.16.0.

This campus service acts as an `anthropic-messages` model gateway, the intermediary between the server and the inference provider, and it rejects streaming. In an upgrade from 0.16.0 or earlier, a gateway like that can make the new release's model calls fail.

One setting covers it: set `inference.gateway.streaming` to `false`. The developer makes this edit in the new release's files only, while the old release is still running, so the value is already in place when the new release starts.